**While fixing our tunnel ID, our Owner noticed that our CA fingerprint shows as revoked on the correct tunnel. What now?**

Replace the certificate authority (CA) that setup created, and do it right away. This applies to a Claude Enterprise MCP tunnel with a setup-issued server certificate when an Owner finds the install's CA fingerprint revoked under **Certificates** on the correct tunnel's page.

Record the old fingerprint. If another tunnel (the wrong one) was involved, you use that old value in two cleanup steps: comparing CA fingerprints with the wrong tunnel's installs, and having an Owner revoke credentials on the wrong tunnel. With a research preview tunnel in claude.ai, the procedure applies only on release 3.0.0 or later.